"The pods are up on our Kubernetes cluster. How does anything actually call our recipe database now?" asks an engineer at a meal-kit company, who has just installed Anthropic's chart.

The Anthropic Helm chart installs the MCP tunnel stack as a single Deployment and attaches it to a tunnel. The next job is usage: attaching a tunneled upstream MCP server, here the recipe server behind the tunnel, to a Managed Agent or to the Messages API.

The engineer takes a route key from `gateway.config.routes`, the tunnel domain and the path that the server serves at, and uses `https://<route>.<your-tunnel-domain>/<path>` in a Managed Agent session or a Messages API request. For the sample MCP server, that address is:

```
https://echo.<your-tunnel-domain>/mcp
```

The same call verifies the deployment end to end from Anthropic's side. MCP tunnels on Claude Platform are a research preview, and using them requires requesting access.